**My laptop is 1512x982, narrower than 1,568 px. No resize needed on Claude Opus 4.5, correct?**

Not correct. Models earlier than Claude Opus 4.7 have two limits for computer use screenshots: 1,568 pixels on the long edge and approximately 1.15 megapixels in total. Your screen passes the first and fails the second, at about 1.48 megapixels. In Python, take the smallest of three values:

```python
import math

def get_scale_factor(width, height):
    long_edge = max(width, height)
    total_pixels = width * height
    return min(1.0, 1568 / long_edge, math.sqrt(1_150_000 / total_pixels))
```

For 1512x982 this returns about 0.88, so you send roughly 1330x864. Claude Opus 4.5 supports computer use only through the `computer_20251124` tool version, which requires a beta header.